**Q: I've always thought of it as binary: you either use AI in your art or you don't. Does Anthropic's creative course see other options?**

It identifies five. The Claude Academy course "AI Fluency for creative work" says a Delegation decision (whether and how to involve AI) tends to end in one of five common outcomes. They divide along a single line, which is whether AI-generated material shows up in the final work the audience encounters. No AI, Consultant, and Tool Builder fall on one side of that line. Co-Creator and Medium fall on the other. Telling the five outcomes apart is one of the course's learning goals.